**Bucket registration: possible failures**

Bucket registration is the Admin API request that creates an External Storage record for Enterprise Frontier Safeguards (EFS, in beta) customer-owned storage. Its causes of failure include these three:

- **No approval:** the organization can make these requests, but Anthropic hasn't approved it for customer-owned storage. The response says to contact your Anthropic account team.
- **No eligibility:** `error.details.error_code` is `organization_not_eligible`, which means customer-owned storage isn't available to the organization.
- **Duplicate:** the same bucket was registered before, and Anthropic refuses a second registration.